**Are back-to-back system messages validated one at a time?**

*I figured each `system` entry in `messages` gets its own position check. My effort-only one is exempt from the strict rule, right?*

Only when it has no content-carrying neighbor. The Claude Messages API evaluates consecutive `system` messages together. By itself, an effort-only message (beta; empty `content`, nothing set but `output_config.effort`) can follow any turn, provided it goes after everything already sent. Next to a system message holding `text`, `tool_addition` or `tool_removal` blocks, it follows the rule for content. The pair must then come immediately after a `user` turn, or an `assistant` turn ending in a server tool result, and must either end `messages` or be followed immediately by an `assistant` turn. Placing the pair after an ordinary assistant text reply, for instance, returns a 400 error.